**Which playground template fits a document review?**

Some texts need structured feedback in which a reviewer approves, rejects or comments on individual suggestions. SKILL.md files, READMEs, specs and proposals are typical cases, though any such text qualifies. For an interactive single-file HTML tool built around that workflow, Anthropic's playground plugin supplies a dedicated template. It is named document-critique and sits in the claude-plugins-official repository on GitHub under the path `plugins/playground/skills/playground/templates/document-critique.md`.